**`read:compliance_user_data` and the user preferences endpoint**

`read:compliance_user_data` is the scope needed to call this Compliance API endpoint, announced in beta for Claude Enterprise organizations on October 15, 2026:

```
GET /v1/compliance/organizations/{org_uuid}/user_preferences
```

It returns the text that each member saved as **Instructions for Claude** in claude.ai and as **Global instructions** in Cowork. An existing Compliance Access Key authenticates the call. A change on January 5, 2027 made the endpoint withhold saved instructions for some members who were part of a domain claim or started moving their personal account's data into an organization.